**Q: Which IDs go in the URL when retrieving a memory version? I assumed I'd need the memory's ID.**

The memory's own ID isn't part of the path. The Claude API's beta Retrieve a Memory Version endpoint takes exactly two path parameters, both strings:

- `memory_store_id` identifies the memory store holding the version, and it looks like `memstore_...`.
- `memory_version_id` identifies the version you want, and it looks like `memver_...`.

They slot in like this:

```
GET /v1/memory_stores/{memory_store_id}/memory_versions/{memory_version_id}
```

A memory version is one recorded change in a memory's history. The prefixes make it easy to check the order: the `memstore_` value comes right after `/memory_stores/`, and the `memver_` value comes last.